The `claude-security --tui` view of the Claude Security plugin uses dark colors by default. The options `--light` and `--dark` select light or dark colors explicitly. If neither is given, the view is light only when the `COLORFGBG` variable names a light background. Both options do nothing when the view runs with 16 colors or no color, because it then uses the terminal's own colors.

```
claude-security --tui --provider anthropic --light
```